Should the issuer be rewritten to a tunnel address? A brewery's developer wonders this while preparing a batch-records MCP server for Claude Enterprise. The identity provider calls itself `https://sso.example.corp:8443`, a name that works only on the brewery's own network, and the developer assumes Claude would try to open it and fail.

With **Tunnel OAuth configuration**, the connector setting that stores OAuth URLs for an MCP server behind an MCP tunnel, no rewrite is needed. The **Issuer** field takes the `https://` issuer identifier that appears in the authorization server's metadata and in its tokens. An internal address is acceptable there, because Claude uses the value only for validation and never connects to it. The developer enters `https://sso.example.corp:8443`, port included, just as the server publishes it.